A team's invoice-extraction service runs on Claude, and they have an eval, a scored test set for answer quality. A smaller model looks faster, and they are arguing over how low the score may go before the speed-up is rejected.

The `/claude-api latency-optimize` workflow sets a quality bar for any change that can alter answers. By default the bar is no worse than today's eval score, within normal run-to-run noise. If the team doesn't answer the quality question, this bar is stated as an assumption and used.

They can instead allow a quality drop. The floor is then a number they give, or the eval's passing score if they give none. Faster changes that score lower, as a smaller model or lower effort might, are reported with score and time beside today's, and the team picks what to apply.